**I travel a fair bit, and a friend told me the Resy plugin for Claude books restaurants all over the world. Is that right?**

That goes further than what the plugin's listing claims. On the Claude marketplace, Resy is described as making it easy "to discover and book restaurant reservations across the United States." The United States is the only geography the listing names, and it makes no statement about reservations in other countries. Within that scope, the stated purpose has two parts: finding restaurants and reserving a table at one. A traveler planning dinners in the United States fits the use that the Resy listing describes.